At https://claude.ai/admin-settings/data-privacy-controls, the Data and privacy page within claude.ai's **Organization settings**, an owner or primary owner can download a CSV containing organization events. The download is separate from the `/v1/compliance/*` endpoints that make up Anthropic's Compliance API, even though the two overlap in covering events. This feature is the audit log export.